**In what order do I roll out approval rules for tools we implement ourselves?**

*We have three tickets for our Claude Managed Agents custom tools: set policies, change the executor, bump the SDK.*

Set the policies last. In Claude Managed Agents (beta), your application runs custom tools, so it must first act on each call's `evaluated_permission`: run on `allow`, confirm first on `ask` and run only if approved, skip on `deny`. Without that, it can execute denied calls or calls awaiting approval.

Update to the latest SDK version beforehand as well, since older tool runners and environment workers can run denied calls. Those in Python SDK 2.16.0, TypeScript SDK 1.16.0, Go SDK 2.17.0 and later handle the outcome logic, though your application still sends confirmations.

Then add `permission_policy` to each custom tool's own definition.